Claude for Outlook does not use Outlook's Smart Alerts, so the add-in gives no warnings at send time. When the user selects Send, Claude does not check the message or invite and does not hold it. A user who wants a draft checked asks Claude to review it before sending.